**Configuring a query to Claude Code from Python**

When a `query()` call in the Claude Agent SDK for Python needs more than a prompt, for instance a system prompt of "You are a helpful assistant" and a `max_turns` value of 1, those settings are collected in one object. That object travels alongside the prompt as `options=options`, and its class is `ClaudeAgentOptions`.

```python
from claude_agent_sdk import query, ClaudeAgentOptions

options = ClaudeAgentOptions(system_prompt="You are a helpful assistant", max_turns=1)

async for message in query(prompt="Tell me a joke", options=options):
    print(message)
```